Claude's Microsoft 365 connector is available on every Claude plan: Free, Pro, Max, Ultra, Team, and Enterprise. Connecting a personal Microsoft account is possible on four of them, namely Free, Pro, Max, and Ultra. Whichever account type is used, the connector holds one Microsoft account at a time, so a user cannot have two accounts connected simultaneously.